While reviewing an account ahead of renewal, a renewals specialist spots two unusual people. One shows up steadily in email, the community and the product. The other was silent for months and suddenly became busy this week. She wants to know what each pattern suggests. The Common Room plugin's Contact Signals Interpretation Guide treats both as relationship signals, its category for patterns in a contact's activity and inactivity.

Consistent activity across multiple channels marks a champion or highly engaged user, and the guide calls such a person a high-value contact. An activity spike after dormancy means that something changed, and the instruction is to investigate why. The guide does not assign a cause to the spike. So she flags the first person as high-value and looks into what happened with the second before drawing any conclusion.